**Q: My Admin API key has just `read:connectors`. I figured I could pass a sibling Claude Enterprise org's ID as `organization_id` and see its connector request block. Why the 404?**

That key cannot read another organization. On Get Connector Request Block (`GET /v1/organizations/connector_request_blocks/{directory_connector_id}`), only a `read:compliance_org_data` or `read:org_audit` key created for all of a parent organization's linked organizations can point `organization_id` at a child organization. Any other key may pass only its own organization's ID, and naming a different organization returns a 404. The `read:compliance_org_data` scope works only while the Compliance API is enabled.

The beta Connectors API requires `anthropic-beta: ce-connectors-2026-09-16` and serves Claude Enterprise organizations only, not Claude Platform (Claude Console) organizations or those with HIPAA readiness enabled.